A model already rates the pull requests at Lena's language-learning app as `low`, `medium`, or `high` risk, and she trusts the ratings after reading them for a while. Nothing acts on them yet, though: she still messages the second reviewer herself to say a change is harmless.

Lena's team uses Claude Approvals, in public beta on Team and Enterprise plans, where rules in `.claude/approvals.yml` set who has to approve. The rating comes from a classifier, a named question about the change with a set of possible answers. To use a classifier's answer, a rule's condition compares it with a value. Her classifier sits in the folder `.claude/classifiers/change_risk/`, so it is written `repo/change_risk`:

```yaml
if: "repo/change_risk = low"
```

The condition is true when the model answered `low`. A rule can then require two people in general and only one under that condition.